Global package installation is discouraged for Agent Skills that run in Claude Code. A Skill, meaning a package of instructions and optional scripts that extends Claude, should install any package it needs locally only. The reason is to keep the Skill from interfering with the user's computer. The guidance concerns where a package goes, which makes it a different rule from the one on the Claude API, where a Skill cannot install new packages during execution at all.